**The layered design of the Zoom Meeting SDK for React Native**

The partner-built Zoom plugin in the anthropics/knowledge-work-plugins repository is a Claude plugin for planning, building and debugging Zoom integrations. Its architecture notes on the React Native Meeting SDK start from one statement: "The React Native package is a wrapper around native Meeting SDKs." A wrapper, in this sense, is a package that sits over another SDK, and here the SDKs underneath are Zoom's native ones for iOS and Android.

The notes divide this arrangement into four layers. The JS API layer is the package `@zoom/meetingsdk-react-native`. The context/hook layer consists of `ZoomSDKProvider` and `useZoom`. The native module layer is `RNZoomSDK`, whose language depends on the platform: Objective-C on iOS and Java on Android. The last layer is the Zoom native SDK itself, which is MobileRTC on iOS and ZoomSDK on Android.

One consequence of the layering concerns versions. According to the plugin's notes, an update to the wrapper can change JavaScript signatures, meaning the form in which the JavaScript API is called, while the native SDK versions evolve independently. The wrapper and the native SDKs are therefore two things to track rather than one: a release of `@zoom/meetingsdk-react-native` can alter what JavaScript code has to call, and MobileRTC and ZoomSDK change separately from it.